The `event_deltas[]` query parameter turns on live previews (`event_start` and `event_delta` events) in Claude Managed Agents for a single stream connection, not for the whole session. If a stream delivers buffered events but no preview events, check first whether this connection passed it, as in this Python SDK call:

```python
stream = client.beta.sessions.events.stream(
    session_id=session.id,
    event_deltas=["agent.message"],
)
```

The other possible cause is that the turn ran on a different thread. Listing `GET /v1/sessions/{sid}/threads` reveals which thread ran.